University instructors who want to spend less time reviewing submissions can use AI grading that cuts that time in half and can be calibrated to match their own preferences. They can also follow student progress in real time through classroom analytics, turn static PDF assignments into interactive worksheets, and customize AI policies that uphold academic integrity standards. Anthropic's case study lists these as the instructor features of Pensive, an AI teaching assistant platform built with Claude.